**Could the summarization step fire one of my tools?**

*Some of my tools have side effects, like creating orders. If I include them when I trigger on-demand compaction on the Claude API, might Claude call one mid-summary? Also, does a separate model do the summarizing?*

No on both counts. In on-demand compaction (beta, header `compact-2026-09-04`), the summarization call reads your tool definitions, yet it never executes a tool. As for configuration, the call takes everything from the request you send: the model, the system prompt, the tools and the thinking settings. If the request names `claude-opus-5-6`, then `claude-opus-5-6` writes the summary, under whatever thinking settings that same request specifies.